**Retriever.search**

`search` is the query method of the Python `Retriever` class, which wraps multiple search indexes in Claude Academy's Building with the Claude API course. It takes `query_text`, plus `k` with a default of 1 and `k_rrf` with a default of 60:

```python
def search(self, query_text: str, k: int = 1, k_rrf: int = 60):
```

The method gets results from all the wrapped indexes and tracks each document's rank across them. It then applies the reciprocal rank fusion (RRF) scoring formula and returns the merged results in sorted order.